**An effort level that comes back when the user reselects a model**

A user of Claude Desktop on third-party (3P) switches from the default model to a second model, changes its effort level, and later starts a new chat. The chat opens on the default model, but once the user selects the second model again, the earlier effort level is used. An effort change on the default model, by contrast, lasts only for its conversation or session. This is how version 19.56994.0 or later behaves when `alwaysStartWithDefaultModel` is `true`.